# Before and After: Three System Prompt Rewrites for Multilingual Claude Apps

The system prompt is the instruction passed in the `system` parameter of a Messages API request. Each rewrite below makes a language requirement explicit there.

**1. A help widget for French speakers**

*Before:* no language instruction. Claude infers the reply language from the conversation.

*After,* in the Python SDK with Claude Opus 5.6:

```python
import anthropic

client = anthropic.Anthropic()

message = client.messages.create(
    model="claude-opus-5-6",
    max_tokens=1024,
    system="Always respond in French, regardless of the language the user writes in.",
    messages=[{"role": "user", "content": "How do I reset my password?"}],
)

print(message.content)
```

Production applications should state the target language, and the system prompt is the most reliable location because it holds the instruction steady over all turns of a conversation.

**2. A translation tool**

*Before:* `Translate the user's message.`

*After:* `Translate the user's message from German to Korean. Respond with only the translation.`

When the job is to translate between two particular languages, the prompt names both of them. Claude can detect a target language on its own, yet spelling out the input and output languages improves reliability. The second sentence asks for the translation with nothing else around it.

**3. Product descriptions that should read naturally**

*Before:* `Always respond in Italian.`

*After:* `Always respond in Italian. Use idiomatic speech as if it were a native speaker.`

The original already fixes the language. The rewrite addresses fluency, using the wording "idiomatic speech as if it were a native speaker," which can be added when more natural phrasing is wanted.